# The object returned when a spend limit increase is approved

In the Claude API, the beta endpoint Approve Spend Limit Increase Request answers a successful call with HTTP 200 and the updated request. The object identifies itself with `"type": "spend_limit_increase_request"` and reports `"status": "approved"`. Nine more fields complete the top level: `id`, `created_at`, `period`, `actor`, `resolution`, `resolved_at`, `resolved_by`, `spend_limit` and `spend_summary`.

**How it was resolved.** An approval made through this endpoint shows `"resolution": {"type": "decision"}`. The `decision` variant covers any resolution other than automatic approval: an approve or deny API call, an admin's action in claude.ai, or an action by Anthropic.

**Who was involved.** The `actor` submitted the request, and `resolved_by` approved or denied it. A user in either position has `"type": "user_actor"` and four further fields: `user_id` (for example `user_01WxYzAbCdEfGhJkMnPqRsTu`), `name`, `email_address` and `deleted`. The `resolved_by` value can also be a scoped Admin API key acting for the organization.

**The limit itself.** The `spend_limit` object describes a cap on metered spend for one scope and period. It has `"type": "spend_limit"` plus `id`, `amount`, `currency`, `period`, `scope`, `is_enabled`, `auto_raise`, `created_at` and `updated_at`. A limit on one user has this scope:

```json
{"type": "user", "user_id": "user_01WxYzAbCdEfGhJkMnPqRsTu"}
```

**Automatic raises.** The read-only `auto_raise` field is `null` unless the limit carries a raise from an automatic approval, which only a Claude Enterprise member's per-user limit can have. When present, it holds `expires_at`, `spend_limit_increase_request_id` and `reverts_to`, the last shaped like `{"type": "amount", "amount": "50000"}`.